A stadium's operations team named its deployment `concourse-link` and applies its manifests with Kustomize. Now the certificate for Claude's connection to the concessions system is due, and the renewal commands that the developer has mention neither that name nor that tool.

The renewal steps for your own server certificate on a Claude Enterprise MCP tunnel follow a few conventions, unless a step says otherwise:

* **Helm:** Commands use `values.yaml` and the name `mcp-tunnel`.
* **Another install name:** That name replaces `mcp-tunnel` in each step and command for the install.
* **Argo CD or `kubectl apply`, including Kustomize:** Follow the Helm instructions wherever the tool has none of its own.
* **Docker Compose:** Commands run in the install's deployment directory.

The stadium's developer therefore follows the Helm steps and writes `kubectl -n concourse-link` wherever a command has `kubectl -n mcp-tunnel`.